A finance analyst's production file covers July and August, but the downtime file begins on the first of August. She needs totals and half expects the software to settle on August for her.

The data-consolidate skill in the Claude for Manufacturing plugin leaves that decision with her. Where source windows overlap only in part, Claude states the overlap in dates and offers exactly two choices, named as such. The skill's example reads: "(1) narrow the join to the overlap, 2026-08-01 to 2026-08-31, or (2) wait for the next export and re-run."

Claude never offers just one choice and never narrows silently, because a line such as "I've scoped every total to August" is a decision that the user did not make. Whichever option the analyst picks, every total that follows is labelled as scoped to that window.